Difficulty headroom, as Claude Platform's eval health checklist uses the term, covers the floor of the score range as well as the ceiling. If existing results show every variant (each model, prompt or configuration being compared) at about 0%, the likelier explanation is a bug in the case or in the grader, the component that decides pass or fail. A task that is truly impossible is the less common cause.